The `thinking-binding-controls-2026-08-01` header enables a beta parameter for Claude Fable 5.2 requests, `thinking.block_binding.prefix_mismatch_behavior`. With the value `"drop_block"`, the Messages API throws away thinking blocks that became invalid after an edit to the system prompt, tools, or an earlier message, and it does not reject the request. The Message Batches API behaves this way without any setting. Losing thinking can increase output tokens, so check that number on your own tasks before relying on the option. The request fragment looks like this:

```json
{
  "thinking": {
    "block_binding": {
      "prefix_mismatch_behavior": "drop_block"
    }
  }
}
```